Sometimes you need to call a Claude API endpoint that isn't documented, while keeping client behavior such as retries. The Anthropic TypeScript SDK (`@anthropic-ai/sdk`) allows this, and it respects the client's options on such calls. Pick the method named after the HTTP verb you need: `client.get` for a `GET`, `client.post` for a `POST`, and likewise for other verbs.

```typescript
const client = new Anthropic();

await client.post("/some/path", {
  body: { some_prop: "foo" },
  query: { some_query_arg: "bar" }
});
```